Anglers log their catches in a fishing club's app, and the club's developer, already on Google Cloud, wants Claude to describe each catch photo. The photos are hosted online, and an agent-based feature is planned for next season. Two similarly named offerings are on the table.

For Claude's vision feature, they behave differently:

- **Claude Models on Google Cloud (Anthropic managed)** offers vision for all models through both the Messages API and Claude Managed Agents, with no restriction to base64.
- **Claude Models on Google Cloud (Google managed)** offers it for all models through the Messages API alone. Image sources must be base64-encoded, and the request size limit is lower than the Claude API's.

Hosted photos and the planned agent both point to the Anthropic managed option. One caveat applies there: an organization admin can turn off **Allow images and PDFs by URL** in the Claude Console. It is on by default.